Managers at Aisha's engineering firm keep asking her to help draft individual reviews, one at a time. She trained them last spring to collect feedback first, score second and write last, yet many start writing right away.

Two wording choices in Claude Cowork address this. First, she asks for a process instead of a single review: "Help me build a /manager-review skill." The output is then a skill, a reusable process she authors once, and every manager inherits the same steps.

Second, she names the steps in sequence: "The skill should walk a manager through gathering input, scoring against our competencies, and drafting the review in our template." Listing gather input, score, then draft tells Claude the order her cycle instructions expect, so the skill matches what managers were already trained on.